`tasks/result` retrieves the result of a completed task in the Model Context Protocol (MCP) proposal SEP-1686, created on 2025-10-20. It is sent by the requestor, the party that attached the task to its request, with `taskId` in `params`:

```json
{
  "jsonrpc": "2.0",
  "id": 4,
  "method": "tasks/result",
  "params": {
    "taskId": "786512e2-9e0d-44bd-8f29-789f320fe840",
    "_meta": {
      "modelcontextprotocol.io/related-task": {
        "taskId": "786512e2-9e0d-44bd-8f29-789f320fe840"
      }
    }
  }
}
```

In the proposal's example, the response holds a `content` array with one text item and `"isError": false`. SEP-1686 preserves the experimental design shipped in the `2025-11-25` specification and is not updated for later changes.